A user profile in Claude Platform OAuth (beta) is a record that stands for one of your customers. It lives in your own Claude organization, meaning your company's organization account with Anthropic, rather than in the customer's. When a customer links to your app, the resulting connection ties the customer's Claude organization to one of your user profiles.